Centralized Management changes where the Claude Compliance API is turned on. When a Claude Enterprise parent organization is enrolled in it, a parent Owner enables the API at admin.claude.com > API keys. The usual path for an Enterprise organization is different: the Primary Owner uses Organization settings > API. The Compliance API lets an organization programmatically pull activity feed events, chat data, and file content.